**Q: I want an automated bot to open a Zoom Video SDK session, then step out and leave a person able to end it. How?**

Use the "Bot as Host" pattern from the Video SDK authorization reference in the partner-built Zoom plugin for Claude. Roles come from `role_type` in each JWT (JSON Web Token). The bot joins with `role_type: 1`, becomes host and creates the session. A user then joins with `role_type: 1` and becomes co-host. When the bot leaves, that user remains co-host and can end the session. Other users join with `role_type: 0` as participants. The reference says this avoids race conditions from runtime host assignment, and illustrates it this way:

```javascript
generateJWT(key, secret, sessionName, 1, 'SessionBot');    // Bot: host
generateJWT(key, secret, sessionName, 1, 'Advisor');       // Advisor: co-host
generateJWT(key, secret, sessionName, 0, 'Customer');      // Customer: participant
```